Some developers want more say over memory curation than the built-in dreams of Claude Managed Agents, a research preview on the Claude API, provide. They may want to write their own prompts, pick the models, set the timing of runs, select the session transcripts to read, and determine how those transcripts are used. Building a dream of one's own makes that possible, and the Claude Cookbook demonstrates it in the recipe titled "Dreaming with a dynamic workflow."